A subtitle-checking tool for a film festival needs a short sizing note before submissions open, and its developer wants the hard numbers for big background jobs in one place.

The tool uses dynamic workflows, a beta feature of Claude Managed Agents. An agent writes a program that runs many agents in session threads, and one execution of that program is a workflow run. Four limits belong in the note:

| What is limited | Value |
| --- | --- |
| Threads working at once in one run | 64 |
| Agents started over a run's whole life | 1,000 |
| Run lifetime | 24 hours by default, or the lifetime the agent sets |
| Runs open at once in a session | 10 by default |

The API doesn't guarantee the 64, so the festival's time estimates shouldn't depend on that exact number.